The `id` field of `BetaManagedAgentsDeletedSession` is deprecated. This object is the response of Delete Session (Amazon Bedrock), the Claude API beta endpoint that permanently deletes a Managed Agents session. Although `id`, a string, is still part of the object, `session_id` is the field to use in its place for the ID of the deleted session.